Claude Tag is what Boris Cherny's team uses for the vertical slice of engineering work, he said on the Ramp episode of Office Hours. His example was shipping an experiment. Tag makes the experiment, lands the pull request, and uses a routine to check in the next day that exposures are balanced. It then cranks up exposure, makes sure the experiment is running, and maybe a couple of weeks later puts up another PR to ship a variant. Cherny only made the initial request and stamped the pull request.